The Zoom plugin's Meeting SDK Windows runbook sets an order for user interface work: "Choose default/full UI first, then move to custom UI after stable join/start." Join/start refers to joining or starting a Zoom meeting. In the same step, "Confirm Integration Surface", the runbook notes that wrapper platforms, which it lists as Web, React Native and Electron, require extra runtime and bridge checks. The plugin is a partner-built Claude plugin in Anthropic's `knowledge-work-plugins` repository.